**Quarterly mode in the tax-season-organizer skill**

Anthropic's small-business plugin, kept in the GitHub repository anthropics/knowledge-work-plugins, includes a skill called tax-season-organizer. One of its reference files, the Connector Query Guide, explains how to pull data from each connected tool for the skill's two modes. Quarterly mode works from a profit and loss report (P&L). Year-end mode gathers contractor payments for 1099s. Both modes concern US federal tax, and the country check in the skill's Step 0 runs before any of these queries.

The guide ranks no accounting ledger above another. Xero and QuickBooks are peers, a rule that comes from the plugin's `shared/connector-neutrality.md` file, and Claude is told to use whichever ledger is connected.

Quarterly mode shows that parity clearly, because both ledgers are asked for the same period: January 1 through the last day of the most recently completed quarter.

With Xero, the skill has Claude call `get_profit_and_loss` for those dates and capture total income, total expenses and net profit. The guide attaches a warning to its Xero quarterly instructions: each tool name listed there is to be confirmed before the first live run.

With QuickBooks, the skill pulls a Profit & Loss report and captures three named fields. `Total Income` is gross revenue, `Total Expenses` covers all operating expenses, and `Net Ordinary Income` is income minus expenses, which serves as the basis for the tax calculation. When QuickBooks returns several income or expense categories, the skill sums them, since the target is one bottom-line net profit figure.